Fifteen minutes is the time that Claude Academy lists for the sixth lesson of its 11-lesson course "Model Context Protocol: Advanced Topics". A learner moving through that Model Context Protocol (MCP) course in order reaches this lesson right after "Roots" and just before "JSON message types". Lesson 6 is titled "Roots walkthrough".